The Close MCP server, which links Close CRM to Claude through the Model Context Protocol (MCP), lists four search tools in the Claude marketplace: `activity_search`, `lead_search`, `perform_search` and `paginate_search`. Apart from these and its groups of `fetch_` and `find_` tools, the server's tool list has three more entries, which are `org_info`, `org_users` and `mcp.read`.